Before approving a budget line for AI-enabled project software, a chief financial officer asks what benefits have actually been reported for users and for leadership. Anthropic's customer story on Asana reported three outcomes from Asana's integration of Claude into its AI features: increased goal clarity, increased productivity, and help in reducing decision-making time for executives. The story explains the mechanism as a shift in where effort goes. With Claude handling routine tasks and surfacing critical insights, users can focus on strategic work. It also says features like automated status updates, intelligent summaries and personalized insights enable leaders to make data-driven decisions faster.